The tax-season-organizer skill in Anthropic's Small Business plugin annualizes before it does any estimated-tax math. Its calculations use projected full-year net profit and not the year-to-date (YTD) figure, by this formula:

`annualized net = YTD net ÷ months elapsed × 12`

Claude is told to show both the YTD and annualized numbers, each labeled. If the business is seasonal, Claude is to ask the user instead of straight-lining the projection.